**`model_context_window_exceeded`: model support**

`model_context_window_exceeded` is the Claude Messages API stop reason for a response that filled the model's context window. Its availability depends on the model. On Claude 4.5 and later models, the API can return the value with no extra setup. On models earlier than Claude 4.5, the request must add the beta header `model-context-window-exceeded-2025-08-26` to enable it.